Netomi draws on three sources of context to infer what a website visitor needs when nothing has been typed, according to Founder and CEO Puneet Mehta. They are what's happening in the world, what the brand already knows about the customer, and how the customer behaves during the visit. Netomi brings these signals together within each brand's privacy and consent policies and keeps refining its picture as the visit goes on. When something is genuinely ambiguous, Mehta said, the AI can ask a quick question within the experience.